User profiles on Claude Platform, the records that attribute Claude API requests to individual end customers of a developer's product, have no effect on billing or pricing by themselves. They take on a billing role in one case. For a developer who uses Linked billing, the user profile is also the way the developer identifies which customer to bill.